"Batch, don't spam" is a rule in notify-templates, a skill of the StockPilot inventory-agent workshop. For sweeps and daily checks, it tells Claude to send one summary notification instead of one per SKU. Claude composes a single message that lists the SKUs it acted on, along with any it deferred, and sends it once at the end. The skill's low-stock template is reserved for a task about a single SKU.